A teammate's instructions say to "sign in at portal.anthropic.com," but the developer reading them gets into the Claude Console through Google Cloud. She maintains a crossword-clue generator for a puzzle magazine and wants to start connecting its cloud project to the magazine's Anthropic organization.

The site in the instructions is the Verification Portal, where cloud accounts are linked, and its address is https://portal.anthropic.com. The way in depends on how a person signs in to the Claude Console. Anyone who signs in through AWS or Google Cloud uses a button instead of the direct sign-in: **Open Verification Portal**, on the Console's Grants or Programs page at https://platform.claude.com/settings/grants.

That button is her route. After arriving, she should read the organization name at the bottom of the portal's sidebar, because a linked account can't be moved to another organization without the account team or Anthropic support.